Before writing a brief, a newsroom fact-checking agent on `claude-fable-5-2` runs several server tools, which execute on the API side. Sometimes the request is then refused. The developer's retry resends the original request to another model and wants a guarantee that this never quietly repeats the tool work.

The retry carries a token from fallback credit, a beta on the Claude API for moving a refused request to another model without paying for caching twice. Some tokens must continue the response, meaning that the retry sends the refused `content` back as an assistant message. If the retry doesn't, the redemption mode decides what happens. Under `strict`, the API returns a 400 error, so the mistake surfaces. Under `best_effort`, the request is served, and the server tools run and are billed a second time. This agent should use `strict` and add the refused `content` to the retry.